As the only marketer at a language school, Priya controls a website, a mailing list and a few social accounts. She wants to know what each is good for and how much work it takes.

The Channel Selection Guide in the campaign-plan skill of Anthropic's marketing plugin covers all three as owned channels:

| Channel | Best for | Typical metrics | Effort |
|---|---|---|---|
| Blog/Website | SEO, thought leadership, education | Traffic, time on page, conversions | Medium |
| Email | Nurture, retention, announcements | Open rate, CTR, conversions | Low-Medium |
| Social (organic) | Awareness, community, brand building | Engagement, reach, follower growth | Medium |

SEO is search engine optimization, CTR is click-through rate, and organic means unpaid. Email has the lowest effort rating of the three and suits keeping current students and announcing new courses. Building awareness and community points her to organic social.